**Half my team has no Claude login. I assume they each need an account before they can ask Claude things in our Slack channels?**

By default they don't. Claude Tag, which is Claude working in your Slack workspace, lets a person tag `@Claude` in a channel without having a Claude account, and that work bills to the organization. An admin can change who is allowed, though, by restricting who can invoke Claude, so check with your admin if a teammate is blocked. Keep in mind that this default covers channels. A one-to-one DM with Claude works differently, because it runs on the individual's own claude.ai account.